An old blog snippet shows a developer how to cap connections for a tide-chart narrator, a Python service that has Claude describe the day's tides. He pastes it in, `import httpx` and all, hands the resulting object to his Claude API client, and requests stop working.

The cause is the library underneath. Since version 1.0, the Anthropic Python SDK (`anthropic`) is built on `httpx2`, not `httpx`. Objects from the `httpx` package, including `httpx.Client`, `httpx.Timeout`, transports and limits, are rejected or fail at request time. Code that imports the HTTP library itself should alias the new one:

```python
import httpx2 as httpx
```

With that line, names written as `httpx.` refer to `httpx2`. For a whole custom HTTP client, the SDK's `DefaultHttpxClient` is the right choice over a raw `httpx2.Client`, because it preserves the default timeouts and connection limits.